**From open to locked: who closes findings in Claude Approvals**

A policy can be as loose or as tight as needed about closing classifier findings. At the loose end, `humans` allows people with write access to close them, the pull request's author among them, and like any single people list it covers all classifiers. In between, a map gives each classifier its own list, and a list of `{ if, from }` sets chooses by condition. At the tight end, only the classifier closes its own findings and a person's resolve alone doesn't. Each choice is a value of `resolution` under `findings` in `.claude/approvals.yml`:

```yaml
    findings:
      resolution: nobody
```